Setting up an eval for a crossword clue generator built on Claude, a developer copies the loop state file from an older project. One field still holds the old project's hash, and she considers computing a new one and pasting it in. In the Claude API skill's hill-climbing workflow (`/claude-api hillclimb`), where an app is changed and re-scored against a fixed eval each round, two keys in `_state.json` concern the harness, meaning the scripts that run and grade the eval. `harness_paths` lists those files:

```json
{ "harness_paths": ["eval/run-eval.mjs", "eval/grade.mjs"] }
```

The other key, `harness_sha`, is written by the eval runner when it is invoked with `--approve-harness`, and it must never be edited by hand. She points `harness_paths` at her own scripts and lets the runner record the value through that flag.